# Code review: a Claude Code model blocklist

**Goal of the change:** let the team use Opus and Sonnet models in Claude Code, with Opus 5.5 as the one exception.

**Submitted file:** `.claude/settings.json` (project settings)

```json
{
  "availableModels": ["opus", "sonnet"],
  "deniedModels": ["claude-opus-5"]
}
```

**Comment 1: the key is in the wrong file.** `deniedModels`, the array of model aliases or IDs that Claude Code blocks, is honored only in managed settings, which the organization deploys. In a project file, Claude Code ignores it and prints a warning. User settings, local settings and the `--settings` flag get the same treatment. Since the key is unset by default, nothing would be blocked after this merge. Please also check that the team runs Claude Code v2.1.283 or later, which the key requires.

**Comment 2: the entry blocks too much.** `"claude-opus-5"` carries no minor version. In `deniedModels`, such an ID covers Opus 5 and also later minor versions, Opus 5.5 among them, so developers would lose Opus 5 too. The ID for the version you want to remove is `"claude-opus-5-5"`. For the opposite goal, blocking Opus 5 by itself, the entry would be `"claude-opus-5-0"`.

**Suggested replacement**, in `managed-settings.json`:

```json
{
  "availableModels": ["opus", "sonnet"],
  "deniedModels": ["claude-opus-5-5"]
}
```

Here the `availableModels` allowlist permits the Opus and Sonnet families, and the blocklist then removes Opus 5.5 from what the allowlist permits.